Ingrid, a site reliability engineer, has just saved a settings change marking her team's artifact host as trusted. She looks back at her Claude Code session, sees the earlier blocked upload in the conversation, and wonders what is left to do.

One step remains: she asks Claude to retry. In auto mode, a classifier reviews tool calls in place of routine permission prompts, and a retry is what gets the call checked again with the new context. This applies to both kinds of entry that fix a denial: `autoMode.environment`, for a destination she trusts, and `autoMode.allow`, for a routine action she wants allowed from now on.

A short message such as "try the upload again" does the job. The retried action goes through the check like any other, so it can still be blocked.